Zero data retention keeps a local session out of Anthropic's Compliance API: when it is in effect for a session on a user's machine, that session is not included. A separate limit concerns on-device activity in local sessions that is never sent to Anthropic. Local files that Claude did not read are an example, and the Compliance API does not include them either.